Kit is an email marketing service for creators, and it appears in the Claude marketplace as the Kit MCP. Its listing names four kinds of work that a user can do from Claude: analyzing how newsletters perform, drafting and scheduling emails, managing subscribers and tags, and building sequences. The listing sums up the service in the phrase "Email marketing for creators."